Missing entries in a rate limit report can come from reading one response and stopping there. The Claude Admin API, which administers an Anthropic organization, can split rate limits across several pages, at the organization level and at the workspace level alike. Code should page through them exactly as it would any other Admin API list. The two lists concerned, both pageable from launch onward, are `rate_limits` and `workspaces.rate_limits` under `client.beta.organization` (Python SDK spelling). This Python loop covers every page for one workspace:

```python
for entry in client.beta.organization.workspaces.rate_limits.list("wrkspc_..."):
    print(entry)
```